**Q: I want something to run in Claude Code every time one particular file changes. My plan was a PreToolUse hook on `Edit` and `Write`. Good idea?**

A FileChanged hook fits better. PreToolUse matches on the name of the tool that Claude is calling, while FileChanged runs when a specific file changes on disk, whatever wrote it. For reacting to changes in a given file, use FileChanged instead of matching file-editing tools by name.

The two events differ in timing and power. Claude Code runs FileChanged hooks after the change has happened, and they have no decision control, so they can't block the write. PreToolUse runs before the tool call is processed and can allow, deny, ask, or defer it.